Talk to your Anthropic account team first if your customers' Claude requests run through a cloud platform and you intend to accept the zero data retention (ZDR) terms. Access might depend on setup by that team, so wait for its confirmation before believing ZDR is active. Keep the breadth in mind as well: an entire account, project, or subscription can fall under ZDR when the platform is Amazon Bedrock, Claude Models on Google Cloud (Google managed), or Microsoft Foundry.